**New to the Claude API here. I enabled extended thinking in my Rust program, and I want to print Claude's reasoning and its final answer with different labels. How do I tell them apart?**

A response holds a list of content blocks in `message.content`, and each kind of block is a variant of the `ContentBlock` enum. Iterate over `&message.content` and match. The `Thinking` variant keeps its text in `block.thinking`, and the `Text` variant keeps the answer in `block.text`:

```rust
use anthropic::types::messages::ContentBlock;

for block in &message.content {
    match block {
        ContentBlock::Thinking(block) => println!("Thinking: {}", block.thinking),
        ContentBlock::Text(block) => println!("Response: {}", block.text),
        _ => {}
    }
}
```

The `message` value is the result of `client.messages().create(params).await?`. Keep the final `_` arm, which the Rust SDK (in beta) always requires for this match.